**Q: How do I get the minor stuff and old bugs to show up in a Claude Code review?**

Add one or both of the include flags to `/code-review`:

```text
/code-review --include-nits --include-pre-existing
```

`--include-nits` brings back nits, which are minor issues such as code that breaks a `CLAUDE.md` rule or a bug that harms nobody. `--include-pre-existing` brings back bugs that were already in the codebase and that your change leaves as they were. Pass just one flag if you want only that kind of finding. Both flags require Claude Code v2.1.339 or later. They matter because `/code-review` hides these findings by default when it runs below `max` effort on Fable models and on Claude Opus 5.5 or later.